**Why `--python 3.12` does not rescue `uv sync` in tau2-bench**

Running Python 3.12, or passing `--python 3.12`, does not stop uv from failing on Python 3.13 resolution when installing tau2-bench. uv's universal lock covers the project's whole declared Python range, and certain transitive dependencies lack a 3.13 wheel, `aws-sdk-bedrock-runtime` among them. The remedy in `TAU_BENCH_SETUP.md`, from Anthropic's "Picking the Right Model" workshop, is to shrink that range in the local clone's `pyproject.toml`. The value changes from `">=3.12,<3.14"` to `">=3.12,<3.13"` on the `requires-python` line.